Workload Identity Federation and service account impersonation both work with the SDK client for Claude Models on Google Cloud (Anthropic managed). Configure them as you would for any Google Cloud API. They work because the client obtains its access token from Application Default Credentials (ADC) when no token provider or credentials object is passed, and any credential source that ADC supports is accepted. Other ADC sources include a gcloud login, an attached service account, and a service account key file.